**Q: Claude Code prints a warning at startup about my usage-report Project. What's it complaining about?**

The wording of the line in an interactive session tells you the fix.

If the line also says `ignored the invalid`, the value it names isn't valid, so Claude Code used the next source in its order of Project sources. Correct the named value.

If the line starts with `No claude.ai Project for usage reports`, the named value isn't a Project UUID or Project ID. Copy the ID again from the Project's address, taking the part after `/project/` and before any question mark. For `https://claude.ai/project/4b1d7e2a-9c3f-4e8a-b6d1-2f5a7c9e0b13`, that is `4b1d7e2a-9c3f-4e8a-b6d1-2f5a7c9e0b13`. When the line says to ask your administrator, have them correct the value in managed settings or the organization default.